**Q: I bought extra usage credits on my Claude Pro account and still have a balance. I assumed cancelling would send that money back to my card. Does it?**

No. Cancelling a Claude Pro, Max, or Ultra subscription doesn't refund usage credits you've purchased. The balance isn't removed by the cancellation either; it stays on your account. The limitation is that usage credits can only be used with an active paid plan, so once your Pro plan ends you can't spend them without one. Your plan remains active until the end of the current billing period, which gives you that window to use the balance. Usage credits also have their own expiration and refund rules, which are worth checking before you cancel.